Claude Mythos 5.1 has these core capabilities for the verified organizations that can use it:

| Capability | Value |
| :-- | :-- |
| Input | Text and images |
| Output | Text |
| Context window | 1M tokens |
| Max output (synchronous Messages API) | 128K tokens |
| Training data cutoff | June 2026 |
| Reliable knowledge cutoff | June 2026 |

The reliable knowledge cutoff is the date through which the model's knowledge is most extensive and reliable.